# The k12-lesson-plan-creation Skill: An Overview

Anthropic's GitHub repository anthropics/k12-teacher-skills holds the source code and evaluation framework for the agent skills included with Claude for Teachers. One of those skills, `k12-lesson-plan-creation`, serves K-12 teachers who need a new lesson built from scratch in math, English language arts (ELA), science or social studies.

The skill produces three things: a teacher-ready lesson plan aligned to standards, materials for students, and an observation template for the teacher. All three arrive in a single output turn as documents that can be edited and printed. The format depends on the conversation. Where the conversation can make Design pages, the package takes the form of Claude Docs and Design pages. Where it cannot, the package is a set of Word documents.

The skill can draw on the Learning Commons Knowledge Graph, a connector that gives Claude access to academic standards across all 50 states, but it does not depend on it. During Step 0, a silent routing step that comes before anything else, the skill tells Claude to check whether the Knowledge Graph tools are present in the conversation. `find_standard_statement` is its example of such a tool. The result of that check determines which path Step 2, the step that grounds the lesson in standards, will follow. The skill describes itself as "fully functional without the connector."

Two organizations hold the copyright, and the license is Apache-2.0. The `license` field in the skill's `SKILL.md` reads:

```
license: "Copyright 2026 Anthropic, PBC · Copyright 2026 Learning Commons · SPDX-License-Identifier: Apache-2.0. Complete terms in LICENSE and NOTICE."
```